**What `latest` resolves to for a Skill, seen from Terraform**

A `latest` reference to a Skill resolves to its newest Skill Version. To see which version ID that is, a configuration using the public-beta Anthropic Terraform provider can read the `items` of the `anthropic_skills` data source, where the value appears as the string `latest_version_id`. No Skill exists with zero versions, since each one holds at least one, so this attribute is never missing from an entry.

```hcl
data "anthropic_skills" "custom" {
  source = "custom"
}

output "latest_resolves_to" {
  value = data.anthropic_skills.custom.items[*].latest_version_id
}
```